**How can I see in Cowork's logs whether a tool call was allowed, and where that approval or refusal came from?**

Use the `tool_decision` event. Cowork's OpenTelemetry export, offered on Team and Enterprise plans, logs it when a tool permission decision is made. Two attributes answer your question. The outcome is in `decision`, which is either `"accept"` or `"reject"`. The origin of the decision is in `source`, which takes one of six values:

- `"config"`
- `"hook"`
- `"user_permanent"`
- `"user_temporary"`
- `"user_abort"`
- `"user_reject"`

To review refusals, filter on `decision` equal to `"reject"` and group the results by `source`. That separates, for example, events marked `"user_reject"` from events marked `"config"`.